**Q: New admin at a healthcare company here. Will Claude Tag pick up access to our EHR automatically? How do I check?**

It won't. Claude Tag, Claude working in your Slack channels, holds no credential of its own for an external system until someone adds a connection. An Owner can add one, and on Enterprise so can a Claude Tag admin or a channel manager. Leave the electronic health record (EHR) and clinical tools unconnected, along with any other system bearing protected health information.

To verify, open each approved channel's `Claude’s access` table, which shows the resolved set of access for that channel. Members' own claude.ai connectors are a separate path that needs its own review, because each reaches whatever that member's account can.